Success on the second Create a plugin call, in Claude Platform's Plugins API, tells you about the first call as well. A marketplace normally allows one plugin per name, so a create that goes through means the failed attempt almost certainly stored nothing. The conclusion is very likely rather than guaranteed. Continue your work with the response that the resent request returned.